Hana has an API token saved in a file on her lab's server and needs to tell the system two things: where the token is and which site may receive it. With Claude Code's self-hosted Agent Proxy, both go into one entry of the secrets file, a YAML file on the proxy's machine.

Every entry is keyed by an id of up to 256 characters made of letters, digits, `.`, `_`, and `-`. Under the id, `material` names the value's source and `allowed_hosts` names the permitted destinations:

```yaml
example-api-token:
  material: file:/etc/agent-proxy/secrets/example-api-token
  allowed_hosts: [api.example.com]
```

This entry sends an API token from that file to `api.example.com`. The id is what Hana later enters on claude.ai as a secret reference, saved as `secret:example-api-token`. A name containing spaces or slashes falls outside the allowed characters.